**Making an agent's file edits rewindable**

A developer who wants the ability to rewind the edits an agent makes to files needs file checkpointing, a feature of the Claude Agent SDK. It is switched on through the session's options object. The field to set is `enable_file_checkpointing` when writing Python and `enableFileCheckpointing` when writing TypeScript, following each language's usual naming pattern in the SDK.